**Identifying which MCP server software answered**

For display, logging and debugging, a Model Context Protocol (MCP) client on version 2026-07-28 can read which server software produced a response. The information is an `Implementation` object that needs only `name` and `version`. Unless specifically configured otherwise, a server SHOULD send it with every response. Because it is self-reported and unverified by the protocol, a client SHOULD NOT base behavior changes or security decisions on it. It sits in the result's `_meta` under the key `"io.modelcontextprotocol/serverInfo"`.

```json
{
  "_meta": {
    "io.modelcontextprotocol/serverInfo": {
      "name": "ExampleServer",
      "version": "1.0.0"
    }
  },
  "resultType": "complete"
}
```